"Will the agent need a whole new set of tools to save and look up its notes?" A research engineer at a university lab asked this while sketching an agent to run repeated data analyses across many sessions. She wanted to understand the mechanism before designing around it.

With memory in Claude Managed Agents, announced in public beta on April 23, 2026, the tools are ones Claude already has. According to Anthropic's changelog, memory mounts onto a filesystem, and Claude reads and writes it with the same bash and code execution tools it already uses for agentic work. Memory is the feature that lets an agent keep what it learns in one session and use it in the next. For her design, this means that saving a finding or retrieving one later is a read or write on that filesystem, done through bash or code execution.